**Switching an MCP tunnel install to private registry copies**

A team that has copied a Claude Enterprise MCP tunnel release into its private registry has two lines of `.env` to change on a Docker Compose install. The reference value `us-docker.pkg.dev/anthropic-public-registry/images/tunnel-client@<client-digest>` gives way to the address of the copied client image, and `us-docker.pkg.dev/anthropic-public-registry/images/tunnel-gateway@<gateway-digest>` gives way to the address of the copied proxy image. This holds for a first install and for later ones. The variables involved are `TUNNEL_CLIENT_IMAGE` for the client and `PROXY_IMAGE` for the gateway.